Suppose a program is already written in asynchronous Python and needs Claude's answer as incremental text. The Anthropic Python SDK covers this case with an async client in place of the synchronous one. The request arguments to the Claude API stay the same as in the synchronous form, and the text still comes from `text_stream`. The call is `async_client.messages.stream(...)`, entered through `async with` and read through `async for`:

```python
async with async_client.messages.stream(
    model="claude-opus-5-6",
    max_tokens=64000,
    messages=[{"role": "user", "content": "Explain how bread rises"}]
) as stream:
    async for text in stream.text_stream:
        print(text, end="", flush=True)
```